An HR generalist has only ever typed questions to Claude and read the replies. A coworker told him that Claude can also take a whole job and return finished work, but he does not know where to switch that on or what to try first.

He is looking for Claude Cowork, the mode in which a user describes a goal and Claude works across files and tools to complete it. To start, he selects Cowork in the mode picker on the home page. For someone who has not tried Cowork before, there are two suggested first steps: install a plugin for his role, or pick an ambitious task that spans many steps, files or sources. He might, for instance, ask for an onboarding guide assembled from a folder of scattered policy notes and checklists.